**We had three failures, and two were on the same operator's watch. My guess is that root-cause-capa won't point the finger at him on that basis. Correct?**

Correct, for two reasons. The root-cause-capa skill in the Claude for Manufacturing plugin checks for clustering by lot, shift, operator, machine and tool change, but it warns about small numbers. Its own example is that three failures split two-to-one is not a pattern, and Claude is told to say that plainly. Even where failures do cluster by operator, the instruction is to name the pattern, not the person. The skill's reasoning is that an investigation that terminates on an individual has usually stopped one question early.